Claude Opus 4.5 has two different model IDs on Google Cloud, depending on who manages the offering, and one shared ID on Microsoft Foundry and Claude Platform on AWS.

| Platform | Model ID |
| :---- | :---- |
| Claude Models on Google Cloud (Google managed) | `claude-opus-4-5@20251101` |
| Claude Models on Google Cloud (Anthropic managed) | `claude-opus-4-5-20251101` |
| Microsoft Foundry | `claude-opus-4-5` |
| Claude Platform on AWS | `claude-opus-4-5` |

The two Google Cloud IDs differ in a single character, the separator before the date.